**The two homes of the `openTelemetry` option in the Anthropic TypeScript SDK**

*I've seen `openTelemetry` passed to the constructor in one file and to `messages.create` in another. Surely one of those is a bug?*

Both are valid; they work at different scopes. On `new Anthropic({...})`, the option configures OpenTelemetry tracing for the client and takes either an object with `tracerProvider` and `traces`, or `false`. In the request options of one call, it holds per-call settings such as `conversationId`.

```typescript
// Client scope; provider is your TracerProvider
const client = new Anthropic({
  openTelemetry: { tracerProvider: provider, traces: { contentMode: "content" } },
});

// Single-call scope
const message = await client.messages.create(
  { model: "claude-opus-5-6", max_tokens: 1024, messages: [{ role: "user", content: "Hi" }] },
  { openTelemetry: { conversationId: "conv_42" } },
);
```